A hobbyist game developer wrote a Claude Code plugin with a hooks module, called a mod, and uses it on his employer's laptop. He declined a command the model proposed, typed a new message while another call was still running, and wonders when the declined command stops counting against his mod.

Claude Code's sec-default mod remembers the model's calls so that a person's mod cannot run them before they are allowed. It forgets a call at `tool.run`, ahead of the hooks beneath, and forgets an earlier one like it at the same moment. A call that was refused, answered by a hook, dropped, rewritten away or routed to another machine stays remembered until the person's next prompt. A prompt queued while a call is under way clears neither that call nor what was rewritten away from it.